**Web search tool combined with `search_result` blocks**

The web search tool gives Claude access to current web content with cited sources. Enabling it in a Claude API request places a requirement on any `search_result` blocks, the blocks that carry an application's own citable content, in that same request: all of them must have citations enabled. Because citations on these blocks are disabled by default, each one needs the setting written out:

```json
{
  "type": "search_result",
  "source": "https://docs.company.com/guide",
  "title": "User Guide",
  "content": [{ "type": "text", "text": "Important documentation..." }],
  "citations": { "enabled": true }
}
```